Routing support tickets by topic at high volume is the kind of latency-sensitive task that Claude Haiku 5.5 is meant for, along with classification and extraction. Its quality, speed and cost follow from how much it thinks, and that amount is set mainly through effort, which offers all five levels on this model. Most work, even agentic coding, should begin at the default, `medium`. A Python Messages API request states it in `output_config`:

```python
client = anthropic.Anthropic()

response = client.messages.create(
    model="claude-haiku-5-5",
    max_tokens=4096,
    messages=[{"role": "user", "content": "Route this ticket: my invoice total is wrong"}],
    output_config={"effort": "medium"},
)
```